Running a spreadsheet agent on Google Sheets from Claude relies on a set of six tools. The agent-related ones are `autosheet_start_agent_google_sheets_spreadsheet`, `autosheet_follow_up_agent`, `autosheet_get_agent` and `autosheet_stop_agent`. The remaining two are `autosheet_get_account` and `autosheet_copy_tab_from_one_spreadsheet_to_another`. Together they make up the full tool list shown in the Claude marketplace for Autosheet, the plugin built by Talarian and described as an "Agent for Google Sheets work".